No API call starts a multi-agent background run in Claude Managed Agents (beta). The agent makes that decision, guided by a line in its `system` prompt describing tasks that warrant one, such as a job with many pieces, work that can go in parallel, or a lengthy task that needs to end sooner. Progress is visible by phases, and every thread in the run is readable. This capability is called dynamic workflows, and the setting behind it is `"workflows": {"type": "enabled"}` on the `multiagent_20261001` type, which Amazon Bedrock does not take.